Photographers ask a Claude-based portfolio builder for a gallery web page. During tuning, the eval script holds each generated page in memory, grades it and drops it, so nobody can check what round two actually built.

The `/claude-api hillclimb` workflow handles model output in two steps. First, the runner writes the file to disk under the variant directory, the folder for that round's version of the app, here `v2/`. Second, it attaches the file to the trace turn that produced it, in `traces/<id>_rep<k>.json`, with a `ref` relative to the flow root:

```json
{"role":"assistant","content":"...","attachments":[{"kind":"html","ref":"v2/out/case_3.html"}]}
```

The full report viewer shows the page below that turn, in a sandboxed scrollable iframe. Because the turn now has `attachments`, any fenced blocks in its text lose their inline-render toggle. The lite report doesn't render the page, so reviewers open it from the path.